After years of sign-up sheets and event registrations, a food bank's volunteer coordinator has an untidy ActiveCampaign account. Labels overlap, some records are inconsistent, and she is unsure how best to group donors apart from volunteers.

The ActiveCampaign plugin for Claude includes `contact-operations` for this work. It manages five things: contacts, lists, tags, segments and custom fields. According to the plugin listing, it is meant for when a user wants to organize contacts, perform bulk operations, clean up data or understand segmentation strategy, meaning how an audience is divided into groups.

Her overlapping labels are a matter of tags and organizing contacts, the inconsistent records are data cleanup, and the donor and volunteer question is segmentation strategy. All three sit within what `contact-operations` covers.